**Q: One programming language lags in our Claude app's eval whichever feature we work on. We've targeted several, with the same result each time. What kind of problem is that?**

A: It points to a structural failure, one of the five root-cause buckets used when a Claude API eval hill-climb (`/claude-api hillclimb`) stalls. "Structural" means that the organization of the artifact, the content you're tuning, is at fault. Any of three signs puts a failure there:

1. The content exists in the artifact, but the model didn't reach it.
2. The same review finding recurs across rounds.
3. One dimension, such as a language or a provider, underperforms regardless of which feature you target.

Your situation matches the third sign. The remedy is to reorganize the artifact instead of adding more content.